Command-line flags, environment variables and stdin (standard input) are the three channels through which a script in an Agent Skill should accept all of its input. When a required input is absent, the script should print a clear error with guidance instead of prompting, because agents run in non-interactive shells and cannot answer prompts.

```
$ python scripts/deploy.py
Error: --env is required. Options: development, staging, production.
Usage: python scripts/deploy.py --env staging --tag v1.2.3
```

The message names the missing flag, lists its valid options and shows a complete invocation.